A security architect at an engineering company has been sketching boxes and arrows on a whiteboard, guessing where a spreadsheet's contents travel when a colleague asks Claude a question from inside Excel.

He can stop guessing. For Claude for M365, Anthropic's Trust Center publishes architecture diagrams that show how user prompts, document content, and responses flow between the Office add-ins, Claude, and the customer's own infrastructure. There is one for Anthropic first-party deployments, where users sign in with Claude accounts, and a companion for third-party platforms (Amazon Bedrock, Google Cloud Vertex AI, Microsoft Foundry, or an LLM gateway). The two are listed alongside each other in the Trust Center resources at trust.anthropic.com, where filtering for "Claude for Excel, PowerPoint, Word" brings them up. Administrators should pick the diagram that matches their deployment mode and review it before rollout.